Shipping real features to real customers is how Anthropic describes what coding agents were doing by the end of their shift in 2025. In Anthropic's account, the agents had been experimental tools and during that year became production systems. This assessment of 2025 opens the 2026 Agentic Coding Trends Report, Anthropic's guide to the trends it predicts for agentic coding.